**My cleanup script may retry the DELETE that removes a service account from a workspace. Will the second try fail because the membership is already gone?**

It won't fail for that reason. On the Claude API, removal through the Remove Workspace From Service Account endpoint (`DELETE /v1/organizations/service_accounts/{service_account_id}/workspaces/{workspace_id}`) is idempotent, meaning that repeating it is safe. The call returns 200 even if the membership was already removed, so your script needs no special handling for a repeat. The consequence is that a 200 doesn't tell you whether this particular request changed anything. A DELETE against the implicit default-workspace membership also returns 200 while leaving that membership in place.